**Five common Zoom RTMS failures and their first fixes**

An outdated Node.js is the likely reason a Zoom RTMS app hits a segmentation fault, and moving to 20.3.0+ is the remedy. Unanswered heartbeats (`msg_type` 12) likely explain connections that close. When nothing arrives, the `media_type` bitmask probably names the wrong media. Doubled connections likely trace to a webhook that was slow to send 200, and a connection that fails likely carries an invalid signature whose generation needs checking. This five-row table is the Quick Diagnostics list in the RTMS skill of the partner-built Zoom Plugin for Claude (anthropics/knowledge-work-plugins on GitHub).